**Q: Could someone show a beginner how to structure try/except around a Claude API call in Python?**

With the Python SDK, go from specific classes to general ones:

```python
try:
    msg = client.messages.create(...)
except anthropic.NotFoundError as e:          # 404
    ...
except anthropic.RateLimitError as e:         # 429
    ...
except anthropic.APIStatusError as e:         # other non-2xx
    print(e.status_code, e.message)
except anthropic.APIConnectionError as e:     # network
    ...
```

`NotFoundError` handles a 404, such as a bad model ID. `RateLimitError` is the 429 case, where you back off and retry. `APIStatusError` picks up any other non-2xx HTTP response and exposes `e.status_code` and `e.message`. The last clause, `APIConnectionError`, covers a network failure that happens before a response arrives.